**Claude pasted a neat paragraph saying the pilot grades "look reasonable." May I approve the grader on that?** I'm going through `/claude-api build-eval` for a meeting-notes app and I'm short on time.

A chat summary isn't how grading gets approved in that workflow. The grader is run on a handful of pilot cases, for example five, and the results are rendered into `report.html`. As the app's owner, you open each case, read the output next to its grade, and decide whether you would have scored it the same way. A summary only reports the grader's view secondhand, and the purpose of the pilot is to compare that view with yours. Ask for the path to `report.html`, read the cases, and then give or withhold your yes.